**Am I right that I'll need a developer to set up the La Growth Machine extension for Claude?**

No. La Growth Machine's listing in the Claude marketplace says plainly, "No coding required". The setup it describes has three steps: install the extension, enter your La Growth Machine API key, and start asking Claude about your outreach. The API key is the one credential you supply yourself, so have it ready before installing. Beyond that, La Growth Machine presents the extension as something you use through ordinary questions to Claude rather than by writing any code.